A Model Context Protocol (MCP) server named `com.example/server` can be published only by the rightful owner of the corresponding domain, and `io.github.username/server` only by the owner of that GitHub account. These reverse DNS names are linked to verified accounts or domains, so a listing's claimed origin can be trusted. The MCP Registry, the official metadata repository for public MCP servers (in preview), calls this mechanism namespace authentication.